**Q: No setup token allowed here, so I'm making the certificate authority myself for a Claude Enterprise MCP tunnel. Exact command, please.**

For the "Your own CA" option, run this in a new, empty directory and use the result for this tunnel only:

```bash
(umask 077; openssl req -x509 -newkey ec -pkeyopt ec_paramgen_curve:secp384r1 \
  -pkeyopt ec_param_enc:named_curve -nodes -sha384 -days 1825 -keyout ca.key -out ca.crt \
  -config <(printf '%s\n' '[req]' prompt=no distinguished_name=dn x509_extensions=ca \
    '[dn]' 'CN=MCP Tunnel CA' '[ca]' basicConstraints=critical,CA:TRUE,pathlen:0 \
    keyUsage=critical,keyCertSign,cRLSign subjectKeyIdentifier=hash))
```

Use bash or zsh with OpenSSL 3. You get `ca.crt` and `ca.key`, an elliptic-curve CA on `secp384r1` with the subject `CN=MCP Tunnel CA`. It is valid for 5 years (1825 days), and you have to replace it more than 90 days before it expires, so set the reminder ahead of that point.